The skill sharing setting in Claude governs more than skills. Sharing a plugin with specific people follows the same organization setting, so an organization that turns skill sharing on has also turned on plugin sharing with people. This applies on Team and Enterprise plans, where a user can share a plugin they uploaded or created.